# Worked Example: Tracing Claude Tag Spend

An administrator at a Claude Enterprise organization wants to know what drives the cost of Claude Tag, which is Claude in Slack. Her existing tooling calls the Claude API's legacy report, `GET /v1/organizations/analytics/cost_report`, with a key that has the `read:analytics` scope. (A new integration would use `GET /v1/organizations/analytics/cost`.)

**Isolate the product.** `products[]` covers all products by default. The value for Claude Tag is `claude-tag`, with a hyphen, unlike underscored values such as `claude_code` or `claude_design`. She also groups by spend category:

```
GET /v1/organizations/analytics/cost_report?starting_at=2026-03-01T00:00:00Z&products[]=claude-tag&group_by[]=claude_tag_category
```

**Narrow to one category.** The five categories are `dm`, `engaged`, `monitoring`, `proactive` and `scheduled`. The `claude_tag_categories[]` filter keeps only the ones named, and usage without a category never matches it. To see which channels produce scheduled spend, she groups by channel:

```
GET /v1/organizations/analytics/cost_report?starting_at=2026-03-01T00:00:00Z&claude_tag_categories[]=scheduled&group_by[]=slack_channel_id
```

For a follow-up on particular channels, `slack_channel_ids[]` restricts the report to usage that originated there.

**Look at one person.** `claude_tag_user_ids[]` expects Slack user IDs, not claude.ai user IDs:

```
GET /v1/organizations/analytics/cost_report?starting_at=2026-03-01T00:00:00Z&claude_tag_user_ids[]=U0123ABCDEF
```

Two kinds of usage can never appear under this filter: anything outside Claude Tag, and Claude Tag usage that is not attributed to a single user. `group_by[]=claude_tag_user_id` gives per-user rows.

The similarly named `user_ids[]` is a separate filter that takes tagged user IDs, and `models[]` limits the report to chosen models, defaulting to all of them. Each array parameter, `group_by[]` included, holds up to 100 items.